**A separate stack or folder for the replacement bucket**

A CloudFormation stack of its own, or a Terraform folder of its own, is what a new Amazon S3 bucket gets when you replace customer-owned storage in Enterprise Frontier Safeguards (EFS), a beta feature. Leave the existing stack as it is. Updating it to point at the new bucket would cost Anthropic its access to the old bucket, which still holds your data.